An application that wants Claude Managed Agents to deliver events to an endpoint registers that endpoint, and its receiving code checks an HMAC signature. These two tasks, registration and HMAC verification, belong to the webhooks feature. Which event types are supported and how delivery behaves are further parts of the same feature that a developer building the receiver would take into account.